**Choosing an exception to raise in anthropic-sdk-python**

A wrong argument type, a value out of range, or a pair of arguments that can't be combined would be reported the same way by any Python library, so Anthropic's Python SDK uses builtins for them: `TypeError` for the first, `ValueError` for the other two. Failures tied to SDK or API logic are different. A failed token exchange, a missing extra, or credentials, a region or a project left unresolved after checking arguments, environment and cloud config each call for a subclass of `AnthropicError`. The repository's CLAUDE.md contributor guide draws this line.